**Q: Can I have AI generate a multiple-choice quiz and trust its answer key?**

No. Claude Academy's AI Fluency for Educators course has you verify that all answers are correct, and it recommends more than multiple choice alone.

For a knowledge check quiz, develop 5-10 questions of varying difficulty, mixing multiple choice, short answer and application types, and connect each to specific objectives. Ask the AI to help write clear question stems and plausible distractors (the wrong options). Create detailed explanations of why right answers are right and wrong ones are wrong.

Beyond correctness, your final check looks for unintended bias or confusion, ensures an appropriate challenge level, and considers how students might misinterpret questions.